**I run product work out of a Claude Project already. Is there a sensible way to add Skills to that, and what would the split be?**

Anthropic's "Skills explained" guide, dated March 5, 2026, suggests combining the two when you want both persistent context and specialized capabilities. Its example is close to your case. A "Product Development" project contains the product specs and user research, and it is paired with Skills for creating technical documentation and analyzing user feedback data. The Project carries static reference material that is always loaded. The Skills, folders of instructions, scripts and resources, carry procedural knowledge and load on demand only when they are relevant to the task.